Four columns in a spreadsheet compare what a fleet-dispatch assistant would cost on Claude Opus 5.6, Claude Sonnet 5.6, Claude Opus 5.5 and Claude Sonnet 5.5. The assistant always has a route-lookup function and decides for itself when to use it. One row, the fixed overhead per request, is still blank.

That row is the tool use system prompt, which the Claude API includes automatically whenever a request uses `tools`. With at least one tool provided and `tool_choice` set to `auto` or `none`, it adds 285 tokens on Claude Opus 5.6 and on Claude Sonnet 5.6. On Claude Opus 5.5 and Claude Sonnet 5.5 it adds 286 tokens.

The versions differ by a single token per request. These counts exclude the route-lookup definition itself and any `tool_use` or `tool_result` blocks, which need their own rows.